A new hire, Olu, can't switch on something that ships with Claude Code and wonders whether his setup is broken or his company decided it. His teammate Sara has a different question: she wrote an extension that others build on and wants to know who depends on it.

Both answers are in `/plugin`, as of Claude Code 2.1.333 (November 30, 2026). That release added a Built-in tab, which lists the built-in plugins by group with plain names and shows the ones an organization's settings lock on or off. Olu can look there for a lock.

For Sara, the release added a `Used by` row. Her extension is a mod, code carried by a plugin, and it provides a noun, something with methods that other mods call. The `Used by` row lists the mods that call that noun.